Some Claude API capabilities can be used while they are still experimental and not yet in the standard API. Cheaper retries after a refusal are an example: with fallback credit on the Messages API, a refusal returns a token that reduces the caching cost of a retry on another model. Because fallback credit is a beta on select models, both the original call and the retry have to opt in. The mechanism for opting in is a beta header, such as `fallback-credit-2026-07-01`.